An apparent regression seen while cases are still running can turn into a gain once the batch completes, and the reverse can happen too. For that reason, an eval hill-climb on a Claude app holds back a round's score until all cases are in, and any unavoidable mid-run number carries an `N/total` flag. The finished result is then announced in the one-line headline of `/claude-api hillclimb`, for example "v3 test 0.71 -> 0.74, change: <one line>".